**Q: Suppose everyone in the Inspector V2 group agrees that the MCP spec needs a change. Is their consensus enough to make it happen?**

Consensus is only the first step. In the Model Context Protocol (MCP) Inspector V2 Working Group, an additive spec change needs Working Group consensus followed by Core Maintainer approval. A breaking or fundamental spec change needs that same consensus and Core Maintainer approval, plus wider review. Expanding the group's scope also requires Core Maintainer approval. Technical design within the group's scope is different, since Working Group consensus alone decides it. The core MCP specification itself is listed as out of scope for this group.